`error.details.error_code` is the response body field where the Claude API's beta Create Workspace Member endpoint places its endpoint-specific error codes. Two such codes exist for this endpoint, which adds a user to a Workspace: `workspace_member_limit_exceeded` (HTTP status 400) and `sandbox_egress_restricted` (HTTP status 403). These are not the only possible failures, since the general HTTP errors that any API method can return apply here too.